Searching for "anthropic" turns up a package with that exact name in more than one registry, which confuses a developer at a wedding-planning marketplace. Her storefront is a Sorbet-typed Ruby app, and a colleague is prototyping a vendor-matching service in Rust.

The name is shared, and the registry tells them apart. On RubyGems, `anthropic` is Anthropic's Ruby SDK, latest version `2.25.0`. It provides Sorbet types, which fit her typed codebase, and streaming helpers for handling Claude's output as it arrives.

On crates.io, `anthropic` is Anthropic's Rust SDK, latest version `0.5.0`. It offers an async client with typed requests and typed errors. The Rust SDK is in beta, a status the colleague should weigh before the prototype becomes a production service.